**My agent forces a function call on every turn. After switching the OpenAI SDK to Claude, those requests fail. Can't I force tools?**

Only on certain models. `tool_choice`, the field that controls whether a tool call is forced, has limited support in Anthropic's OpenAI SDK compatibility layer for the Claude API. Some Claude models return a 400 error when the setting compels a call, and this applies to both ways of forcing one: the value `"required"` and naming a particular function.

When your model is one of those, set `tool_choice` to `"auto"`:

```json
{"tool_choice": "auto"}
```

The tool definitions can keep their `name`, `description` and `parameters`, which are all fully supported.